**Our monorepo has a web app in `apps/web` and an API in `server`. Do I need separate Claude Desktop projects to preview both?**

One `.claude/launch.json` can hold both. In the Claude Desktop Code tab, the `configurations` array takes several entries, each with its own `cwd`, a working directory relative to the project root:

```json
{
  "version": "0.0.1",
  "configurations": [
    {
      "name": "frontend",
      "runtimeExecutable": "npm",
      "runtimeArgs": ["run", "dev"],
      "cwd": "apps/web",
      "port": 3000,
      "autoPort": true
    },
    {
      "name": "api",
      "runtimeExecutable": "npm",
      "runtimeArgs": ["run", "start"],
      "cwd": "server",
      "port": 8080,
      "env": { "NODE_ENV": "development" },
      "autoPort": false
    }
  ]
}
```

The two entries treat port conflicts differently. Because of `"autoPort": true`, the frontend takes a free port when 3000 is occupied. The API has `"autoPort": false`, so it requires port 8080 exactly, and Claude fails with an error if that port is in use.